**Output text is the biggest line on our bill. Which control does the real work?** *I keep seeing `max_tokens`, stop sequences and prompt changes mentioned together and can't tell their roles apart.*

On the Claude API, they have three distinct jobs when long visible responses are the expense.

The main control is the prompt: specify the shape you want and include an example of it. For a ticket classifier, that might be one sample reply showing a category and a single-sentence reason.

`max_tokens` is the backstop behind that instruction, not the primary way to get brevity.

A stop-sequence sentinel handles early exits. It is a marker string set as a stop sequence, letting the model end its response early.